# Worked example: a developer on the Anthropic API using Claude Code 2.1.282

A developer runs Claude Code 2.1.282 in a wide terminal, connected directly to the Anthropic API with telemetry off, and is building on Managed Agents. Four changes in this version apply to the session.

**Permissions.** The developer works in auto mode, a permission mode that uses a classifier. Both conditions for the new default hold, namely a direct Anthropic API connection and telemetry off, so auto mode uses the server-side classifier. To opt out, the developer would start Claude Code this way:

```bash
CLAUDE_CODE_AUTO_MODE_SERVER=0 claude
```

**Reading comfort.** Long lines of explanation are hard to follow, so the developer sets `maxProseWidth`. Claude's prose is now capped in width, while code blocks and tables still fill the terminal.

**Managing resources.** The developer wants Managed Agents resources kept in version control. The `claude-api` skill, as updated in 2.1.282, recommends `ant apply` for keeping those resources as version-controlled files.

**Refusal costs.** Last, the developer wonders how refused requests are charged. The updated `claude-api` skill separates two cases. A mid-stream refusal bills at normal rates. A pre-output refusal counts against rate limits, and for its billing the skill links to the "How refusals are billed" docs.